Bold typography, a cohesive dark theme and purposeful motion replaced standard components and minimal visual hierarchy in an admin dashboard that Anthropic had Claude generate twice from one prompt. A blog layout traded default system fonts and a flat white background for an editorial typeface, atmospheric depth and refined spacing. A SaaS landing page lost its Inter font, purple gradient and standard layout and gained distinctive typography, a cohesive color scheme and layered backgrounds. In all three pairs, published November 12, 2025, the added ingredient was Anthropic's frontend design skill, a document of design guidance that Claude loads when needed.